Polishing the wording of a code-review instruction takes many small edits. Farah, a QA engineer, wanted to test each version inside one ongoing Claude Code conversation, but her edits seemed to be ignored, so she had been starting from scratch after every tweak.

The flag for her case is `--system-prompt-snapshot off`. Normally Claude Code records the system prompt (Claude's standing instructions) on the first request and reuses it until the conversation is compacted, even across `--continue` runs. With `off`, it rebuilds the prompt on every request instead, so the text she passes on each launch is used without waiting for compaction or a new conversation.

```bash
claude --continue --append-system-prompt "Draft rules" --system-prompt-snapshot off
```

She edits the quoted text and reruns the command. The flag requires Claude Code v2.1.257 or later, defaults to `on`, and works in both interactive and non-interactive modes.